**`--continue`, `--resume`, and the session picker with an active `/goal`**

Resuming a Claude Code session with `--continue`, `--resume`, or the session picker restores a goal that was still active when that session ended. A goal is the completion condition set with `/goal`. Two of its figures don't carry over: the turn count and the timer both reset. Getting the goal back through the `claude --resume` picker needs Claude Code v2.1.239 or later.